# Test plan for an in-house Plugins API wrapper

This plan covers a library that wraps the Plugins API for a Claude Enterprise organization. Each case runs against stubbed responses.

**T1. New string values.** Stub a plugin with an unseen component type, `reach`, and scan field value, a marketplace with an unseen `source`, and an error with an unseen code. Pass: the wrapper treats each as an unknown string and does not fail. All of these can gain values at any time, so closed enums are a defect.

**T2. Page size bounds.** Pass: the wrapper allows `limit` from 1 to 100 for plugins, installation settings, and shares, and from 1 to 1,000 for versions and marketplaces. Omitting `limit` must be understood as 20.

**T3. Ordering.** Stub three versions. Pass: callers get the most recent one first, which matches the newest-first order of every list in the API.

**T4. Who follows the cursor.** Stub a response with `next_page` set. List iterators in the Anthropic SDKs, PHP excepted, fetch the following page on their own, and so does the CLI. Pass: any code path built on PHP, cURL, or the CLI with `--format raw` does not assume that behavior. The PHP and cURL paths must request each page and send its `next_page` as `page`.

**T5. Header combinations without the beta.** Build requests that omit the `ce-plugins-2026-09-01` beta, and stub `400` for each: no `anthropic-version`, an invalid `anthropic-version`, an unrecognized beta, a beta that the organization cannot access, and two conflicting betas. Pass: the wrapper reports a request error to be fixed.